Suppose a team already has resources on Claude Platform and wants to manage them with an infrastructure tool. Those existing resources can be imported. One detail needs attention during setup: the required credentials are stated separately for each kind of resource. The tool that supports this management and import path for Claude Platform is Terraform.